Cheaper but weaker on research, stronger but dearer on coding: one model upgrade produced both results in Anthropic's tests. Over the 44 DeepResearch Bench II tasks scored for every model, the newer version saved 20% to 61% at each effort level and lost 4.7 to 7.0 points. Over 463 SWE-bench Pro subset problems whose reference solutions pass without network access, at default effort, it solved 96.3% for $1.39 USD per solved task versus 92.4% for $1.17 USD. The move was from Claude Fable 5.1 to Claude Fable 5.2.